**Q: The news check in the S&P Global earnings preview skill looks back 90 days and can be dropped if time is short, yes?**

Neither part is right. The `earnings-preview-single` skill in the partner-built S&P Global plugin (Anthropic's `anthropics/financial-services` repository) marks its recent-news search as mandatory, and the window is 60 days; the 90-day figure applies to estimate revisions. Claude runs the Kensho Grounding query "[TICKER] [company name] recent news developments" and records material news: M&A, product launches, executive changes, regulatory actions, partnerships, legal developments, tariffs, or any event that could affect the upcoming earnings print or forward guidance. For each item it notes the date, the headline and the potential earnings impact.